**Do I need separate handling for each generated-file and artifact 404 message?**

*The Compliance API has given me several different wordings so far and my switch statement keeps growing.*

One handler is enough. The wording varies with the endpoint, the form of the ID and what is missing, but all are 404 `not_found_error` responses with the same fix. The possible messages are:

- Generated-file metadata endpoint: `Generated file not found`
- Generated-file content endpoint: `Generated file content not found` or `File content not found`
- Either generated-file endpoint: `File not found` or `Chat conversation not found`
- Either artifact endpoint: `Artifact version not found`

In every case, look up the chat the ID came from and check whether it was deleted. Branch on the status code and `error.type`, since message strings might be reworded over time.